**How a specific error lets Claude recover a room booking**

A staff member asks Claude to book room 612 through a company's MCP (Model Context Protocol) server. The `book_room` call fails with a message saying that no room has the ID 612 and that `find_available_rooms` can supply the ID. With that guidance, Claude can learn that "Room 612" is only the name on the door, find that the ID is 17, and retry. Had the reply been just `Error executing tool book_room`, a wrong ID, an already booked room and an API outage would all look the same. That unexplained reply is the bare error to avoid.